**Network secrets on shared environments**

A network secret is the way to let sessions in a shared Claude Code cloud environment use an API key. On Team and Enterprise plans, an Owner adds it while editing the environment on the **Cloud environments** admin page. The key is stored outside the session's VM, though sessions can read it if the API repeats it in a response. Don't include secrets in the shared environment's variables, because members' sessions read them. Self-hosted environments don't have network secrets.